The fix that Claude Code proposed for Wanjiru's payments SDK was nearly right, except that it added a parameter to a function her customers call. Her instinct, learned from years of web searches, is to delete everything and word the request again from scratch.

She doesn't need to. When Claude Code's first answer is off, the habit that works is to correct it like a colleague rather than a search engine: stay in the conversation and say what is wrong. Wanjiru replies:

```text
That changes the public API; keep the signature the same.
```

Claude keeps everything else and adjusts only that point. The parts of the fix she was happy with stay in place, and her one-sentence correction does the work that she expected a fully rephrased request to do.